**Q: What's inside `config.cloud` when I read an environment with the Anthropic Terraform provider?**

For an Anthropic Cloud environment, the `anthropic_beta_environment` data source puts two read-only nested blocks under `config.cloud`. One is `networking`, the network configuration policy. The other is `packages`, the package manager configuration. Each has a nested schema of its own, and you reach them through the `config` attribute:

```hcl
data "anthropic_beta_environment" "example" {
  environment_id = var.environment_id
}

output "networking" {
  value = data.anthropic_beta_environment.example.config.cloud.networking
}

output "packages" {
  value = data.anthropic_beta_environment.example.config.cloud.packages
}
```

Both blocks report what the environment has configured; the data source does not let you set them.